Feeding a sample HTTP/1.1 request on standard input, under the proxy's own account, shows how a hook behaves without any live traffic:

```sh
printf '%s\r\n' 'GET https://git.example.com:443/ HTTP/1.1' 'Host: git.example.com' '' | env -i PATH=/usr/local/bin:/usr/bin:/bin CLAUDE_AGENT_PROXY_REQUEST_ID=0 CLAUDE_AGENT_PROXY_BODY_TRUNCATED=0 <hooks folder>/request
```

The command sets `CLAUDE_AGENT_PROXY_REQUEST_ID` and `CLAUDE_AGENT_PROXY_BODY_TRUNCATED`, and `<hooks folder>` stands for the install folder's path. This is the test for a request hook, the executable that blocks or answers requests through the self-hosted Agent Proxy in Claude Code. Install the hook and read it first, then run the test ahead of starting the proxy with that hook.